**Botify plugin in the Claude marketplace**

Botify is a plugin listed in the Claude marketplace at claude.com/marketplace/plugins/botify. Its listing centers on Botify MCP, the connection between AI assistants and the Botify platform. According to Botify, this connection links the assistants a team already uses, including ChatGPT, Claude and a company's own, straight to Botify. The stated result is that anyone on the team can get answers and get work done without opening the Botify platform itself.